The Auto mode check test confirms that Microsoft Foundry reviews Claude's actions in Claude Desktop on 3P, and it should be done before the built-in safety check ends on February 16, 2027. For each model that users can select, start a Code session in Auto mode on one device. The test passes when the diagnostic report shows a `verdict` line and no `no_verdict` line. Skip any instruction about the **Server-side Auto mode checks** setting, which has no effect with Microsoft Foundry. If the results call for checking a gateway, check the proxy set with a base URL key, if you use one.